The owner of a yoga studio types a short request for help ranking higher in search and wonders what she will be asked before anything useful comes back. In Anthropic's Marketing plugin (repository anthropics/knowledge-work-plugins), the `/seo-audit` skill tells Claude to gather four inputs from the user and, if they are not provided, to ask before proceeding. The first is the URL or domain to audit, or a topic or keyword when running in keyword research mode. The second is the audit type. The third, which is optional, is the target keywords or topics she already targets or wants to rank for. The fourth, also optional, is competitors, meaning domains or companies to compare against. If she has her studio's web address and her preferred search terms ready, she can supply them with the request.